The tools available in a conversation decide how differentiated lesson documents get made. If no tool can create an artifact from a published type, or the tool's type list lacks Design, the instructions come from `rendering/docx.md`. If Design does appear among the types, they come from `rendering/claude-artifact.md`. This check belongs to the output step of `k12-lesson-differentiation`, an agent skill in Anthropic's anthropics/k12-teacher-skills repository.